Old tool output piles up in a home-inspection agent that walks through a property report room by room. Its developer wants earlier tool calls cleared from the conversation, and he borrows a request from another C# project whose `Betas` list holds `compact-2026-01-12`.

That flag belongs to a different feature. In the Claude API C# SDK, `compact-2026-01-12` goes with compaction's `BetaCompact20260112Edit`. Clearing tool uses is context editing, whose type is `BetaClearToolUses20250919Edit` and whose flag is `context-management-2025-06-27`. The matching pair sits on a beta `MessageCreateParams` from `Anthropic.Models.Beta.Messages`:

```csharp
Betas = ["context-management-2025-06-27"],
ContextManagement = new BetaContextManagementConfig
{
    Edits = [new BetaClearToolUses20250919Edit()]
},
```

Context editing is a beta feature, so the request is sent with `client.Beta.Messages.Create`. The edit's settings are optional and are left out here.